A chemist who needs a synthesis path from in-stock materials can, according to Anthropic, give Claude a drawn structure or a SMILES string (a molecule written as text), run retrosynthesis, and review every route for selectivity, step order and protecting-group strategy. A biologist can take raw feature counts from scRNA, WGS, ATAC, MS-Spec or similar molecular datasets through to biologically resolved results. Anthropic names no model version for these two uses, which it lists for the Claude Team plan for scientists.